"If the CA was revoked" names the steps an engineer follows when the Owner's comparison in a Claude Enterprise MCP tunnel leak check shows that the organization's own certificate authority (CA) was revoked. Calls fail until that CA is replaced. If a connect token leaked, new connect tokens are deployed before the engineer starts those steps. The Owner follows only the first case that applies, so an unknown certificate or token takes precedence over this one.